**Design note: controlling information flow in a Claude Managed Agents team**

This note describes a three-agent design on Claude Managed Agents (beta), following the curriculum-planning notebook that the Claude Cookbook published on July 15, 2026. A coordinator sends a topic to a researcher, forwards the findings to a lesson writer, and assembles the unit plan.

**One agent reads the web.** The researcher holds `web_search` and `web_fetch`, and the writer has both disabled. With no search of its own, the writer can rely only on what the coordinator hands it, so its lessons stay anchored to material that the researcher already vetted.

**That agent's reach can be narrowed.** Allowed-domain and blocked-domain lists are part of the web tools' configuration. In production, they let the researcher be fenced to trusted standards sites.

**Reports have a declared shape.** Each subagent's system prompt instructs it to answer the coordinator via `send_to_parent` and gives the JSON layout to use. The researcher's layout includes `"standards"`, `"misconceptions"` and `"sources"` arrays. The writer's prompt ends this way:

```
Return via send_to_parent: {"days": [{"day": 1, "objective": ..., "warm_up": ...,
"main_activity": ..., "exit_ticket": ...}, ...]}
```

**Spending follows the difficulty of the role.** The `effort` field on an agent's `model` object is the team's chief cost control, because higher levels permit more tokens per inference call and lower levels limit them. The researcher runs at `high`, since matching standards to a unit takes judgment. Should the team grow to include a formatting or triage agent, that agent could run at `low` while the researcher keeps its level, as effort is a per-agent setting.